**Scenario: three requests about one Claude Enterprise member in one week**

Jane Smith (`user_01AbCdEfGhIjKlMnOpQrSt`) holds the `user` role in a Claude Enterprise (claude.ai) organization. The administrator handles her requests with the Admin API, using an Enterprise Admin API key scoped to match each call. From cURL, the key travels in the `x-api-key` header next to `anthropic-version`. The Python SDK sends both for you and reads the key from `ANTHROPIC_API_KEY`.

**Finding her.** `GET /v1/organizations/users` lists members and supports lookup by email. In Python:

```python
client = anthropic.Anthropic()

users = client.organization.users.list(limit=20)

for user in users:
    print(f"{user.id}: {user.email} ({user.role})")
```

With the ID in hand, `GET /v1/organizations/users/{user_id}` returns her record.

**Monday.** Jane stayed signed in on a demo machine at a trade show. The administrator calls the beta endpoint `POST /v1/organizations/users/{user_id}/sign_out`. She is signed out everywhere and remains a member.

**Wednesday.** Her team wants her role set to `managed`, meaning that her permissions come from the custom roles attached to her groups. A role change is `POST /v1/organizations/users/{user_id}`.

**Friday.** Jane resigns. `DELETE /v1/organizations/users/{user_id}` removes her from the organization, which Monday's call did not do.

**Scopes used.** Member and invite `POST` and `DELETE` calls need `write:members`. Group `POST` and `DELETE` calls need `write:rbac_groups`, and Wednesday's assignment of `managed` needed that scope as well as `write:members`.

Had Jane been an `owner`, `membership_admin` or `primary_owner`, the API could not have modified or removed her.